**When old thoroughness guidance overshoots**

Suppose a system prompt has long urged the model to be thorough, and after an upgrade a small bug fix now begins with a wide survey of the repository and several side investigations nobody requested. That pattern fits a model that already explores more before acting than its predecessors, particularly when `effort` is set high. Such exploration frequently improves the outcome, but the old thoroughness guidance needs tuning for the new model. The model with this tendency is Claude Opus 4.6.